**Q: Which SQL words does the `db-reader` hook script in Claude Code catch? Would lowercase `delete` slip past it?**

Lowercase `delete` is caught. The example subagent's `validate-readonly-query.sh` runs before Bash calls and does a case-insensitive, whole-word match on `$COMMAND`, the command it extracted from the hook input. It looks for nine keywords: INSERT, UPDATE, DELETE, DROP, CREATE, ALTER, TRUNCATE, REPLACE and MERGE.

```bash
if echo "$COMMAND" | grep -iE '\b(INSERT|UPDATE|DELETE|DROP|CREATE|ALTER|TRUNCATE|REPLACE|MERGE)\b' > /dev/null; then
  echo "Blocked: Write operations not allowed. Use SELECT queries only." >&2
  exit 2
fi
exit 0
```

A match exits with code 2, which blocks the command. Anything else reaches `exit 0` and isn't blocked, including writes that use none of these nine words, so a read-only database user is still needed.